# How to Add Limble CMMS or Onshape in Claude for Manufacturing

Two vendors in the Claude for Manufacturing plugin's `known-systems.md` publish their own MCP (Model Context Protocol) servers: Limble CMMS and Onshape. That makes both Tier 1 in reach on the plugin's access ladder, yet neither belongs to the four supported connectors. The `onboarding` skill mentions them as an option in its Step 12 and does not quote their setup steps. The `custom-connector` skill works from the details below when a plant chooses to add one.

## Limble CMMS

The server is `https://mcp.limblecmms.com/mcp`.

1. A Limble Super User generates an API key at *Settings → Configuration → API Keys*. The secret is shown once.
2. The client ID and secret are set as `LIMBLE_CLIENT_ID` and `LIMBLE_CLIENT_SECRET` in the environment that the connector runs in.
3. They are sent as the `Limble-Client-ID` and `Limble-Client-Secret` headers.

The credentials never enter the conversation, and the server's write scope is unconfirmed.

## Onshape

The server is `https://fs-mcp.labs.onshape.app/mcp`, and it is an Onshape Labs app.

1. Opt in to Onshape Labs.
2. Open the Onshape App Store and find **FeatureScript MCP Server**.
3. Click **Subscribe**. Sign-in is automatic, so there is nothing to generate.

Whether the subscription costs anything is not stated publicly, so the price is unconfirmed. No skill in the plugin uses the Onshape server, since `design-space-explore` and `rfq-to-quote` are built on Autodesk Fusion. Connecting Onshape enables nothing today, and the file instructs Claude to tell the user so.